`claude-cli://open?q=` deep links, which carry a prompt for Claude Code in the `q` value, gained support for multi-line prompts in version 2.1.91 (April 2, 2026). A newline is written in its encoded form, `%0A`, which had been rejected before that release. This link holds a prompt of two lines:

```
claude-cli://open?q=first%0Asecond
```